A pull request for a fleet-maintenance tool adds forty lines that decide which verdict wins when an agent event seems to state its outcome in two places. The reviewer wonders whether that tie-breaker can ever fire.

It can't. In Claude Managed Agents, a tool-use event evaluated under the `auto` permission policy has a top-level `evaluated_permission` string and a nested `evaluation.evaluated_permission.type`, and the nested value always equals the top-level one.

```json
{
  "evaluated_permission": "deny",
  "evaluation": {
    "type": "auto",
    "evaluated_permission": { "type": "deny", "reason_code": "high_risk" }
  }
}
```

The reconciliation code can be deleted. The top-level field suits branching, since it is reported under any policy, though it is absent on some `agent.custom_tool_use` events. The nested object is still worth opening on `ask` and `deny` outcomes, because the `reason_code` lives there.